**MIT, Apache 2.0 and public domain: licensing behind an nf-core workflow**

Public domain status applies to the NCBI SRA Toolkit, the Apache License, Version 2.0 covers Nextflow, and the MIT License covers the nf-core pipelines themselves. Each of the three components therefore has different terms. The listing comes from the Licenses part of the nextflow-development skill, the skill for running rnaseq, sarek and atacseq in the bio-research plugin of Anthropic's knowledge-work-plugins repository.